**`applyFlagSettings()` and invalid settings**

`applyFlagSettings()` sends Claude Code a request to apply settings, and a request that contains invalid settings is rejected as a whole. Nothing in it is applied, valid entries included, and the settings from before the request remain in force. Claude Code reports:

```text
apply_flag_settings: nothing in this request was applied and earlier settings stay in force. Fix or remove these invalid settings and send it again
```

Correct or delete the invalid settings, then repeat the request.